# How to use the limit reset from Claude's Holiday 2026 promotion

Alongside its doubled usage, Claude's Holiday 2026 usage promotion gives some people on Pro, Max, Ultra, Team and seat-based Enterprise plans one limit reset, a single-use way to clear accumulated usage.

**1. Check that you have one.** The reset goes only to plans that started, and seats that were added, before December 21, 2026 at 10am PT. HIPAA-enabled organizations don't receive it.

**2. Think before changing plans.** After a move to a smaller plan, you can't use the reset. You may lose it if you move to or from a Team plan, or if your plan ends and you buy it again.

**3. Open Settings > Usage.** The reset is there in Claude on web, desktop and mobile. With usage credits turned on, you may not be offered the reset at the moment you reach a limit, but it remains usable from Settings > Usage.

**4. Use it by December 24, 2026 at 11:59pm PT.** An unused reset expires. This deadline falls well before the end of the doubled usage on January 3, 2027.

**5. Know what changes.** The reset clears both your five-hour usage and your weekly usage, and that includes Fable usage. Your usual reset times stay where they were.

The reset falls under the same terms as the rest of the promotion. It has no cash value and can't be transferred to anyone else. It may be removed for fraud, abuse or violation of Anthropic's terms. Anthropic may also end or change the offer early, and it will tell users in the app if it does.